Call Get chat messages before deleting a claude.ai chat if the files that Claude gave the user are to be deleted too. This Compliance API endpoint (Claude Enterprise only) exposes their `claude_file_` IDs in two places: `generated_files`, and `files` on assistant messages. After the chat is deleted it no longer returns these IDs, and no endpoint lists the remaining files by chat. Even while the chat exists, the response might not list every file that remains.